An amateur football league's app has an agent that writes match previews every Friday. The season has ended, and the developer wants the job quiet until autumn, when she will also change the kickoff day.

In Claude Managed Agents, this job is a scheduled deployment, an agent tied to a cron schedule (beta header `managed-agents-2026-04-01`). There are two ways to stop one, and only pausing can be undone. With the Python SDK:

```python
client.beta.deployments.pause(deployment.id)
# next season
client.beta.deployments.unpause(deployment.id)
```

The alternative, `client.beta.deployments.archive(id)` or `POST /v1/deployments/{deployment_id}/archive`, is terminal. Archiving stops the schedule, and the deployment can no longer be modified afterward, so the autumn edit would be impossible. Archive suits a job that is finished permanently, such as previews for a tournament that will never be held again.